**Where to put an approval rule for an in-process MCP tool (TypeScript Agent SDK)**

Suppose calls to `delete_record` should need approval or be blocked. Passing a policy to `createSdkMcpServer()` does not work, since that function's `tools` option takes only tool definitions. The rule goes one level out, on a copy of the returned config under `mcpServers`, as an entry naming the tool with `permission_policy` set to `always_ask` or `always_deny`. This policy `tools` list is available from TypeScript Agent SDK v0.3.301 and is enforced by Claude Code v2.1.301 or later.

```typescript
// deleteRecord is defined with tool()
const records = createSdkMcpServer({ name: "records", tools: [deleteRecord] });

const mcpServers = {
  records: {
    ...records,
    tools: [{ name: "delete_record", permission_policy: "always_ask" as const }]
  }
};
```